A math-tutoring site wants Claude to spend less time reasoning over routine homework. The developer worries that turning reasoning down will impose a hard cap, leaving the occasional tough proof with no thinking at all.

Claude Platform's effort parameter doesn't work as a cap. It is a behavioral signal that shapes how many tokens Claude tends to spend, not a strict token budget. At a lower level, Claude continues to think when a problem is hard enough, though it thinks less than it would at a higher level.

On models where adaptive thinking is available, effort is the recommended control for thinking depth. The developer sets `output_config.effort` on each Messages API request, for instance `output_config={"effort": "low"}` in the Python SDK. Because the level is a signal, he shouldn't treat it as a guarantee of an exact token count per answer.